# Worked example: a quick ip-legal setup with an existing company profile

Suppose a lawyer has already configured another plugin from Anthropic's `anthropics/claude-for-legal` repository and now sets up `ip-legal`, the intellectual property plugin, by running its cold-start-interview skill:

```
/ip-legal:cold-start-interview
```

**The shared profile is found.** Claude looks for `~/.claude/plugins/config/claude-for-legal/company-profile.md`, finds it and reads it. The skill prescribes a one-line check: "You're [name], [practice setting], at [company], [industry], operating in [jurisdictions]. Right? (Or say 'update' to change the shared profile.)" The lawyer confirms, so the company questions are skipped.

**The lawyer picks quick, and Claude gives the orientation.** Claude explains what the plugin maintains: a practice profile (brand watch list, approval chain, cease-and-desist triggers), a portfolio register with renewal deadlines, and clearance and triage memos for each matter. Practice-area mix, jurisdiction footprint, enforcement posture and approvers go into a plain-text file that every skill in the plugin reads, and any answer can be changed later.

**An earlier remark comes up.** Before starting setup, the lawyer mentioned a colleague who approves enforcement letters. The skill requires Claude to ask before using that detail. The profile's inputs are typed answers and explicitly shared documents, so Claude may not consult personal Claude history, unrelated conversations, prior sessions, user memory or the home-directory CLAUDE.md.

**The config is written.** The quick path covers only Part 0 (role, practice setting, integrations) and Part 1 (practice-area mix). All remaining settings carry `[DEFAULT]` markers. Claude closes by noting that output which feels off usually traces to a default worth tuning, and that the whole interview is available at any time:

```
/ip-legal:cold-start-interview --redo
```